**We moved our developers to a new organization, but their computers still accept the old one's Claude Code commands. Do we just wait?**

You can wait, since a computer may keep accepting the earlier organization's Enterprise Admin Console commands, such as `hooks` and `statusLine`, for up to 30 days. Two options make it switch sooner, and either takes effect the next time Claude Code starts:

- Name the new organization in `forceLoginOrgUUID` in the computer's managed settings. If that computer also runs Claude Desktop on your provider, put `"parentSettingsBehavior": "merge"` next to it.
- Delete `~/.claude/state/hybrid-organization-lock.json` in the developer's user account on the computer.

One of the two is enough.